A newly hired advisor has inherited a household with years of records and one review on the calendar. He wants his prep to catch what is timely without turning into a copy of the whole client file.

The `/pre-meeting` skill in Anthropic's Claude for Financial Advisors plugin gives Claude instructions on both points. It tells Claude to watch for milestone triggers in the client data while assembling the prep document. It also tells Claude to treat all client data as confidential and to include only what is needed for the meeting being prepared. The skill's reason is that the file carries client data, so it "holds what this meeting needs and nothing more." The advisor sets the scope: if he names a single account, Claude is told not to silently widen it to the household.